**No refund on the statement yet after moving to Claude Team**

A statement that shows no refund right after switching from Claude Pro, Max, or Ultra to Team fits the normal timing. Roughly 24 hours pass between the Team payment going through and the refund being issued, and some banks then need several further business days to display it. For a plan purchased through Google Play that wait doesn't apply, although a few days may go by before the money shows up. These timings describe the prorated refund for the unused portion of the individual plan's billing period.